The `citations` object controls whether Claude cites a `search_result` block, which holds developer-supplied text in the Claude API. It contains a boolean field named `enabled`. The object is optional and citations are disabled by default, so they have to be requested explicitly:

```json
"citations": {"enabled": true}
```

Although the setting is written per block, it can't vary within a request: all search results sent together must use the same value.